**Quick spec check on Claude Opus 5.5: model ID, context size, output cap?**

The ID is `claude-opus-5-5`, the context window is 1M tokens, and max output is 128k tokens. Claude Opus 5.5 launched on September 22, 2026 as a model for long-running agentic coding and knowledge work. At launch it was available in five places:

- the Claude API
- Claude in Amazon Bedrock
- Claude Platform on AWS
- Claude Models on Google Cloud (Google managed)
- Claude in Microsoft Foundry

Claude in Amazon Bedrock and Claude Platform on AWS are two separate entries in that list, so AWS customers had both routes from the first day.